**Security review flagged our Claude federation rule, which has only `subject_prefix: "repo:your-org/*"`. What's the actual exposure?**

The reviewer is right. In Workload Identity Federation (WIF), the federation rule's `match` block determines which GitHub Actions runs can exchange their identity token for an Anthropic access token. That prefix alone matches every repository in your organization. Without a `ref` constraint, it also matches `pull_request` runs triggered from forks. Anyone able to open a pull request against a matching repository could therefore obtain a federated Anthropic token for the Claude API.

Lock `match` to the narrowest scope that fits your use case. For example, name one repository with `repo:your-org/your-repo:*` and add `"ref": "refs/heads/main"` under `claims`, which leaves out pull-request runs and feature branches.